The `stakeholder-summary` skill in the commercial-legal plugin of Anthropic's claude-for-legal repository converts contract review findings into language a business stakeholder will read. One row of its translation table covers "SLA credits capped at 10% of monthly fee," a limit on the credits paid when the service goes down. The skill's business version is: "If the service goes down, we get a small credit back. It won't cover the cost of the downtime to the business."